**Comparison: three accounting skills in the TRES Finance Plugin**

Three skills in the TRES Finance Plugin for Claude Code deal with how transactions are accounted for. They differ in what they act on and in what they aim to produce.

| Skill | Acts on | Purpose |
|---|---|---|
| tres-asc845-swap-reprice-skill | Swap transaction legs | Reprice them so that clearing accounts net to zero |
| tres-cost-basis | Cost basis calculation in TRES Finance | Check status, view or change strategy, recalculate, review financial issues |
| tres-erp-rule-suggestions | ERP accounting rules | Map every transaction type to the correct chart of accounts entries |

The swap skill cites ASC 845, titled Nonmonetary Transactions, as the basis for its repricing. It is meant for users who ask to reprice swaps or to fix residuals in a clearing account.

Cost basis work involves a choice of method, which tres-cost-basis calls a strategy. Six strategies are named: FIFO, LIFO, AVG, MAX_GAINS, MAX_LOSSES and FIFO_IMPAIRMENT. A user can see which one is set or switch to another, and the same skill can trigger a recalculation.

The rules skill is described as a guide. It walks users through creating ERP (enterprise resource planning) accounting rules for crypto organizations on the TRES Finance platform, and it performs the mapping from transaction types to chart of accounts entries with a layered rule engine.